A junior investigator sees that patients in one group of a randomized trial are slightly older on average, and he wants to add a column of p-values to show that the gap is harmless. The clinical-trial-protocol skill in Anthropic's life-sciences repository rules this out for the baseline characteristics table, with the instruction "NO statistical testing between arms". Baseline comparisons are descriptive only, and no p-values are presented. The skill's rationale is that randomization ensures balance, so hypothesis testing at baseline is inappropriate. The investigator reports age in each arm as mean ± SD, median and range, and reports categorical variables as n (%), with no test of the difference.